**Q: Our developers run Claude Desktop Code sessions over SSH, and a few use WSL on Windows. The laptops already have client certificates for our mTLS gateway. I assumed that covers the remote sessions too?**

It doesn't cover them by itself. With Claude Desktop on third-party (3P) and a gateway that requires mutual TLS, Code sessions over SSH or in Windows Subsystem for Linux (WSL) also need Claude Code to have a certificate on the SSH host or inside the WSL distribution. Be careful if you supply it through Claude Code managed settings there: new managed settings can replace Claude Desktop's policy, including the sandbox. Follow the procedure for adding a key to Claude Code managed settings to avoid that.